**My compaction summaries come back with `<think>` sections in them. Quick way to strip those in Python?**

Use the `remove_thinking_blocks(text)` helper from the Claude Cookbook's "Session memory compaction" recipe (January 2026), whose summary prompt asks Claude to analyze the transcript in `<think>...</think>` tags first:

```python
import re

def remove_thinking_blocks(text: str) -> tuple[str, str]:
    matches = re.findall(r"<think>.*?</think>", text, flags=re.DOTALL)
    cleaned = re.sub(r"<think>.*?</think>\s*", "", text, flags=re.DOTALL).strip()
    return cleaned, "".join(matches)
```

You get back a tuple. The first item is the text with the think blocks removed, and the second is those removed blocks joined into one string.